`record_key` is a required string on the pulse day record, the per-site, per-day history row of the claude-for-manufacturing plugin's morning plant pulse. Its form is `<site>_<YYYY-MM-DD>`, and it serves as the `ArtifactData` document key in `pulse_days`. When the pulse is re-run for the same day, the new run overwrites the record stored under that key.

```yaml
record_key: Fairview_2026-08-31
```